**Which peer statistic feeds which DCF assumption in the financial-analysis plugin's DCF command?**

The discounted cash flow (DCF) command in the financial-analysis plugin of anthropics/financial-services gives Claude a table that links each output of the comps (the comparable company analysis) to a DCF input. EV stands for enterprise value and P/E for price to earnings.

| Comps Output | DCF Input |
|---|---|
| Peer median EV/EBITDA | Terminal exit multiple range |
| Peer 25th-75th EV/EBITDA | Sensitivity analysis range |
| Peer median growth rate | Benchmark for revenue assumptions |
| Peer median EBITDA margin | Target margin in terminal year |
| Peer median P/E | Cross-check implied P/E from DCF |

EV/EBITDA appears twice: the median sets the exit multiple range, while the 25th to 75th percentile spread sets the range for sensitivity analysis.